# Decision memo: should the EFS bucket share an AWS account?

**Question.** Our Enterprise Frontier Safeguards (EFS) bucket on Amazon S3 will hold retained data, transcripts and review files. We can deploy its CloudFormation stack into an account that other teams use, or keep the account to fewer people.

**What sharing exposes.** Anyone in the account who can create IAM roles, or who holds wide S3 and KMS rights, can read transcripts, review files and file metadata. They can also delete files and cut off Anthropic's access. The decision turns on who holds those rights today.

**What logging covers.** CloudTrail data events for the bucket record every delete a role makes, naming the role and its source identity. They must be turned on, and they do not include lifecycle expiry.

**Readers do not need broad rights.** Staff access is granted in each user's own IAM policy, and the stack stays unchanged:

- To read: `s3:GetObject` under `transcripts/` and the review folders, `s3:ListBucket` limited to those folders by an `s3:prefix` condition, and `kms:Decrypt` on the key.
- To see earlier versions: `s3:GetObjectVersion` and `s3:ListBucketVersions`, limited the same way.
- To write responses: `s3:PutObject` on `review-responses/*`, plus `kms:GenerateDataKey` and `kms:Decrypt`. Responses must use the bucket's default encryption, since Anthropic cannot read one under another KMS key.

The same key encrypts retained data, so these users get no S3 grant on other folders.

**The exposure outlasts the stack.** The key and bucket use `DeletionPolicy: RetainExceptOnCreate` and `UpdateReplacePolicy: Retain`. Deleting the stack, after reading "Stop using your bucket", ends Anthropic's access, yet the bucket, bucket policy, lifecycle rules and key remain. Retained data stays in the account until we delete it ourselves.

**Recommendation.** List who can create roles or holds wide S3 and KMS rights, then weigh that list before sharing.